A site reliability engineer, Ingrid, trusts `terraform plan` to reveal any change a teammate makes by hand. She wonders whether that holds for the list of helpers her lead agent can start.

In the Anthropic Terraform provider, `anthropic_beta_bedrock_agent` defines a Managed Agents agent on Amazon Bedrock, and `multiagent.coordinator.agents` lists the agents its coordinator may spawn. Each entry uses either an `agent` attribute, with optional `id` and `version`, or an empty `self` attribute for recursive self-invocation:

```terraform
multiagent = {
  coordinator = {
    agents = [
      { agent = { id = anthropic_beta_bedrock_agent.writer.id } },
      { self = {} },
    ]
  }
}
```

The gap concerns `self`. If someone replaces that entry with another agent outside Terraform, the plan does not show the change, so a clean plan does not tell Ingrid that the `self` entry is still in place.